`anthropic.StopReasonToolUse` is the `StopReason` constant in the Anthropic Go SDK that permits a manual tool loop to execute Claude's tool calls. Tools should run only when `resp.StopReason` has this value, since any other stop can cut a tool call off. The loop deals first with `pause_turn` (a server-side tool at its iteration limit) and then exits on every remaining stop reason.

```go
if resp.StopReason != anthropic.StopReasonToolUse {
    break
}
```